Files over 30 MiB are a case where Anthropic doesn't read Microsoft Purview sensitivity labels, and the Compliance API reports it as `not_checked`, the same value used when a read doesn't finish. An Office file that is in an older format, damaged, or protected by a password can defeat the read, which produces `unreadable`. An image is a kind of file that labels aren't read from, so it gets `not_applicable`. All three are values of `type` in `purview_sensitivity_labels`, in beta for Claude Enterprise organizations.